**Agent, MCP and custom tools compared at the approval step**

Claude Managed Agents (beta) applies permission policies to three kinds of tool: the agent toolset, MCP toolsets and custom tools. The approval flow is mostly shared, with one difference in who does the work afterward.

*What triggers a pause.* For every kind, a call gets the outcome `ask` in one of two ways. Either the tool's policy is `always_ask`, or the policy is `auto` and the server's evaluation ended without a determination.

*How the call appears.* The event type depends on the kind: `agent.tool_use`, `agent.mcp_tool_use` or `agent.custom_tool_use`. The answer is a `user.tool_confirmation` event in all three cases, and a single `events` request may hold several of them.

*What follows an approval.* After `"result": "allow"`, the tool runs. For a custom tool, running it is your application's job, and so is sending the result back. When no blocking call is left unresolved, the session carries on.

*Where the policy is written.* Toolsets take it in `default_config` or in a `configs` entry for one tool. A custom tool takes it directly in its definition, as in this entry for the `tools` list of `client.beta.agents.create(name=..., model="claude-opus-5-6", tools=[...])` in the Python SDK:

```python
{
    "type": "custom",
    "name": "add_ticket_note",
    "description": "Add an internal note to one support ticket and return the note ID.",
    "input_schema": {
        "type": "object",
        "properties": {
            "ticket_id": {"type": "string"},
            "note": {"type": "string"},
        },
        "required": ["ticket_id", "note"],
    },
    "permission_policy": {"type": "auto"},
}
```

*What to prepare.* Custom tools carry a version risk. An outdated tool runner or environment worker can go ahead with a call that was denied, so install the latest SDK version before the `permission_policy` key is added, and confirm that your own code checks each call's outcome.